Which federation scope covers the OpenAI-compatible chat endpoint of the Claude API? It is the one built for calling Claude and nothing more, which also reaches Models and Messages, with streaming and token counting, inside the rule's workspace. Managing resources such as Files or Skills falls outside it. On the Workload Identity Federation rule, the `oauth_scope` value that grants this set of endpoints is `workspace:inference`.